An organization on a Team plan or an Enterprise plan can turn on Anthropic's agents that review GitHub pull requests, push fixes to them, and check them against an approval policy. Those two plans are the ones that offer Claude Ship, the name for Code Review, PR Steward (public beta), and Claude Approvals (public beta) together. Being on the right plan isn't always enough: Zero Data Retention, the HIPAA configuration, or customer-managed encryption keys each make the agents unavailable, and Approvals carries additional limits.